The first deployment for a dance school's class-swap assistant ends with Helm reporting a hook error. The developer starts rereading the code of his timetable MCP server, assuming that the bug is his own.

The error points to another place. He is installing the Helm chart for MCP tunnels, a research preview on Claude Platform, with programmatic access. In that mode the setup component runs as a pre-install hook Job, and `helm install` waits for it to complete. That Job exchanges the cluster's projected ServiceAccount token through a Workload Identity Federation rule, fetches the tunnel token and registers a CA with Anthropic.

When `helm install` fails with a hook error, the troubleshooting topic to open is "Setup component authentication failures". One known cause of failed authentication is the audience: the chart defaults to `api.anthropic.com`, the Console form suggests `https://api.anthropic.com`, and the two values must match byte-for-byte.